**Organization and key errors from the Claude token counting endpoint**

*Experienced with the API, but I want to verify something. I assumed the organization-level and key-related errors on `count_tokens` would all be 403s. True?*

Only one of these is a 403. The Claude API's `POST /v1/messages/count_tokens` endpoint returns `organization_media_urls_disabled` with HTTP status 403. Three others come with HTTP status 400: `organization_on_hold`, `organization_url_fetch_disabled` and `claude_code_key_creator_not_member`.

Take care with the two URL-related names, which look alike but differ in status: `organization_url_fetch_disabled` is a 400, and `organization_media_urls_disabled` is a 403. Matching on `error.details.error_code` in the response body, where each of these codes is reported, is more precise than matching on the HTTP status.